A disabled KMS key breaks both directions of traffic on a customer-owned Amazon S3 bucket in Enterprise Frontier Safeguards (EFS), which is in beta: writes to the bucket and reads from it start to fail. Scheduling the key's deletion has the same effect. Do neither for as long as you keep the bucket, or you'll have to restore the key. If disabling is all that happened, and no deletion was scheduled, the repair is to enable the key again.